# Troubleshooting: an MCP tool is missing over Streamable HTTP but shows up over stdio

**Symptom.** An MCP server on revision 2026-07-28 defines several tools. A client on the Streamable HTTP transport lists all of them except one, while a stdio client lists every tool.

**Likely cause.** The missing tool has an invalid `x-mcp-header` annotation. This schema property marks a tool parameter for mirroring into an HTTP header. Servers are free to skip it, but Streamable HTTP clients MUST support it, and they MUST reject any tool definition whose annotation breaks the constraints. Rejection means leaving that tool out of the result of `tools/list`, which keeps one malformed definition from blocking the valid tools. Clients on other transports, stdio included, MAY ignore the annotation altogether, and that explains the difference between the two lists.

**First step.** Read the client's log. A client SHOULD log a warning that gives the tool name and the reason for rejection.

**Check the annotation's value.** It is invalid if it is empty, if it fails the HTTP field-name token syntax (`1*tchar` in RFC 9110 Section 5.1), or if it contains a control character such as `\r` or `\n`. It is also invalid if another `x-mcp-header` value in the same `inputSchema` is identical or differs only in letter case.

**Check the annotation's position.** The annotated property MUST be statically reachable, meaning that every step from the schema root is a `properties` key. Nested objects are fine on that condition. A path through `items` or another array keyword, through `oneOf`, `anyOf`, `allOf` or `not`, through `if`/`then`/`else`, or through `$ref` invalidates the annotation and the whole tool definition with it.

**Fix.** Correct the value, move the annotation to a reachable property, or remove it.